Event hooks on a custom `http_client` are called with `httpx2` objects in `anthropic` Python SDK 1.x: the `request` and `response` arguments come from `httpx2`, the maintained fork of `httpx`. The low-level `client.get`, `client.post` and sibling methods follow suit, so the `cast_to=httpx.Response` form now involves `httpx2.Response`. Attributes are the same as in `httpx`, which limits the edits to annotations and type checks.

```python
import httpx2

def on_response(response: httpx2.Response) -> None:
    ...
```